Code that processes vault, webhook endpoint and workspace events from the Claude Compliance API feed can handle a common set of fields across activities such as `platform_vault_deleted` and `platform_workspace_archived`. The kind of activity is in the optional `type`, and the optional `id`, `created_at`, `organization_id` and `organization_uuid` sit beside it, with the two organization fields nullable. One shared field is not marked optional and takes 12 possible shapes, among them APIActor, UserActor and UnauthenticatedUserActor: `actor`.